# Practice Mix: The Branching Question in the ip-legal Onboarding Interview

The ip-legal plugin in Anthropic's claude-for-legal GitHub repository learns a user's intellectual property practice through a skill called cold-start-interview, which interviews the user and writes a practice profile. After asking for the user's role, the skill has Claude ask about the practice mix, meaning the IP subject matters the user works in, before anything else. That placement is deliberate: the answer branches the remainder of the interview, so an IP generalist receives the full interview while a specialist receives a 3-minute one.

The question reads "Which IP subject matters do you work in? (Select all that apply)" and offers six options:

- **Patents:** prosecution, litigation, licensing, or both
- **Trademarks:** clearance, prosecution, enforcement, brand protection
- **Copyright:** clearance, licensing, DMCA, enforcement
- **Trade secrets:** protection programs, misappropriation, employee exit
- **Open source:** compliance, licensing, policy
- **Design:** design patents, trade dress

Choosing an area is only the first level of scoping. For every area picked, Claude is instructed to record a sub-focus, such as "patents — prosecution and licensing, not litigation", so that later questions can skip sub-branches that do not apply. A patent practice that does only prosecution has no need for the litigation approval chain. A trademark practice limited to brand protection has no need for the prosecution or docketing questions.

The skill gives several illustrations of the branching. A trademark-only practice is not asked about patent filing strategy, a patent-only practice is not asked for a brand watch list, and an engineer working only on open source with attorney access is not asked about the approval matrix for sending a cease-and-desist letter.